Before her team installs anything new, engineering manager Dana writes a short inventory of what it contains. A developer has asked to add a WordPress helper from the Claude marketplace, and she needs to know how many parts it has and what each one does.

WP Repo Standard includes four components: adopt, assets, new and submit. Adopt brings an existing WordPress plugin or theme repo up to the wordpress-plugin-boilerplate standard. Assets makes or refreshes a plugin's directory images in `.wordpress-org/`. New starts a plugin from wordpress-plugin-boilerplate. Submit prepares a plugin or theme for the WordPress.org directory and sees it through review.

One detail matters for her count. The listing's opening description shows three slash commands, `/wp-repo-standard:new`, `/wp-repo-standard:adopt` and `/wp-repo-standard:submit`, while assets appears as the fourth item under "What's included". Her inventory therefore has four lines.